Tom Brzezinski, a parks department supervisor, tried to switch one setting for his staff in Claude for Government and couldn't. He is the organization owner, so he assumed something was broken, signed out, signed back in and tried another browser. Nothing changed. Next to the setting was a label he had skipped over: **Locked by your tenant**.

That label explains the behavior. On the organization-level Config page, found under **Settings > Config** in the organization view of the admin portal, a setting marked **Locked by your tenant** can be changed only by a tenant administrator. The tenant is the level above Tom's organization, and being an organization owner does not let him alter a setting the tenant has locked. If Tom needs a different value, the person to ask is a tenant administrator.